A stuck pod is what to look for when the 330-second wait expires while you stop a Helm-installed Claude Enterprise MCP tunnel stack. Check `kubectl -n mcp-tunnel get pods` first, and only then retry:

```bash
kubectl -n mcp-tunnel scale deployment/mcp-tunnel --replicas=0
kubectl -n mcp-tunnel wait --for=delete pod --timeout=330s \
  -l app.kubernetes.io/instance=mcp-tunnel,app.kubernetes.io/component=gateway &&
  helm uninstall mcp-tunnel -n mcp-tunnel
```

Replace `mcp-tunnel` if the install has another name. The `&&` holds back the last part until the gateway pods are deleted, and that last part is `helm uninstall`.